**Testing system prompts in plugin-dev's guide**

Plugin-dev's system prompt design guide proposes two checks for an agent's system prompt. The completeness test asks whether the agent, working from the system prompt alone, can handle typical task execution, the edge cases mentioned, error scenarios, unclear requirements, large or complex inputs, and empty or missing inputs. The clarity test has the author read the prompt and ask four questions: can another developer understand what the agent does, are process steps clear and actionable, is the output format unambiguous, and are quality standards measurable?